**Our lab uses several AI tools. Are the working habits in AI Fluency for Scientists only useful with Claude? I also don't want to stop doing my own thinking.**

The habits are not limited to Claude. "Build good habits for working with AI," a section of the Claude Academy course AI Fluency for Scientists (beta), teaches seven habits that apply to any task and any AI tool. Its premise is that how you work with an AI affects the result as much as what you ask for. On your second concern, the habits are meant to keep you in control of your work: you get better results while the thinking and the decisions stay yours.